**Create Invite (Claude API)**

Create Invite is the Claude API endpoint that invites a user to join the organization by email. It is listed among the beta Organization endpoints and is called with the `POST` method on the invites collection:

```
POST /v1/organizations/invites
```

The same path, called with `GET` instead, is the List Invites endpoint, which lists the organization's invites.